**Decision guide: should a QuickDesign brief go to Sora 2?**

The QuickDesign skill treats Sora 2 Image-to-Video (`sora2-i2v`) as an opt-in model. These questions follow its rules for Claude.

**Did the user ask for it?** Explicit requests such as "Sora 2", "use Sora" or "Sora kalitesi", where audio quality is the driver, are one of the two permitted reasons to use it.

**Is the brief a cinematic single shot?** That is the other permitted reason. A multi-segment UGC video, meaning a user-generated-content style piece assembled from several cuts, does not qualify on this ground.

**Does it fit in one take?** The skill describes the right job as one shot of 4, 8 or 12 seconds with no multi-segment cuts.

**Must the voice stay the same across segments?** If so, Sora 2 is the wrong choice. It does not accept `audio_urls`, and it generates a new voice on each call, so the voice character drifts across cuts. For that reason the skill warns against using it as a default substitute for Seedance R2V (Seedance 2.0 reference-to-video) on multi-segment UGC. It states that the R2V option `--reference-audio` is currently the only way to lock a voice over several segments.

**Is a Sora 2 clip already made and a follow-up wanted?** The earlier voice cannot be locked. The skill lists three paths:

- Treat the new segment as standalone, with no continuity expected.
- Produce the content as a single longer Sora call.
- Move the work to Seedance R2V.